The Convertfile plugin for Claude is made up of two components. The first, named Convertfile, connects to mcp.convertfile.io. The second is convertfile-conversions, which converts a picture, a sound or a text file with Convertfile and answers questions about file formats and how a conversion goes.